**Claude Code v2.1.295 and marketplace submodules**

Claude Code v2.1.295 or later fetches git submodules selectively when it clones a plugin marketplace repository: it takes only the submodules that hold plugin files. Versions before v2.1.295 fetch every submodule in the repository, including nested ones. On those earlier versions, a marketplace repository with a large submodule can make Claude Code run past the clone timeout while it fetches that submodule.